A real-estate listing writer skipped Claude Opus 5 and still runs on Claude Opus 4.8. Its maintainer wants to go straight to Claude Fable 5.2 and needs to know which migration steps fit.

The steps for moving from Claude Opus 5 apply, with `claude-opus-4-8` as the model ID replaced by `claude-fable-5-2`. They carry over because the two Opus models share key traits. Both accept `thinking: {type: "disabled"}`, forced tool choice and the `computer_20251124` tool. Both return text between tool calls as `text` blocks, and both are available under legacy zero data retention (Legacy ZDR).

Claude Opus 4.8 and earlier models also have extra changes, to be read first, and these win wherever the two sets differ. One example: thinking is off by default on Claude Opus 4.8, while Claude Fable 5.2 thinks on requests with no `thinking` field.